In a Python Flask handler for Claude Managed Agents webhooks, `client.beta.webhooks.unwrap()` (a beta SDK method) goes inside a `try` block. An exception leads to the response `"invalid signature", 400`, and a handled event ends with `"", 204`.

```python
import anthropic
from flask import Flask, request

client = anthropic.Anthropic()  # reads ANTHROPIC_WEBHOOK_SIGNING_KEY from env
app = Flask(__name__)


@app.route("/webhook", methods=["POST"])
def webhook():
    try:
        event = client.beta.webhooks.unwrap(
            request.get_data(as_text=True),
            headers=dict(request.headers),
        )
    except Exception:
        return "invalid signature", 400

    # handle event here
    return "", 204
```